A warehouse dashboard that Marek maintains keeps two standing requests open for updates from a locally launched server. Updates sometimes land in the wrong panel, because his code guesses where each one belongs from the order in which it arrives.

The dashboard is a Model Context Protocol (MCP) client using the stdio transport, which carries all of the server subprocess's messages on one shared `stdout` channel with no per-request streams. His standing requests are `subscriptions/listen` requests, and the notifications delivered for them are mixed in with everything else on that channel.

Specification version 2026-07-28 gives him an exact key. Clients MUST correlate these notifications using the `io.modelcontextprotocol/subscriptionId` field in the message's `_meta`. For each such notification, Marek reads that field and routes the update to the panel that owns the matching subscription.